**A conversation about build alerts from a Claude Managed Agents session**

**Priya:** I want the agent to post to Slack when a build finishes. I have an incoming-webhook URL. Can I store it in a vault, the Managed Agents credential store?

**Tomás:** No. With an `environment_variable` credential, sandbox code holds an opaque placeholder, and the true value replaces it as the request leaves for one of the credential's allowed hosts. That replacement touches headers and body only. A webhook's secret is part of the URL path, and paths are never rewritten.

**Priya:** So Slack is out?

**Tomás:** Only the webhook. For any endpoint with its secret in the path, move to header-based auth. With Slack, call `chat.postMessage` and send a bot token in the `Authorization` header. A header is somewhere substitution does reach.

**Priya:** One of our deployments uses a self-hosted sandbox, where our own worker runs the file and bash tools. Same approach?

**Tomás:** Not there. `environment_variable` credentials are not yet supported on self-hosted sandboxes. Register a custom tool, which is a tool your application executes. It is also the answer anywhere else a vault credential doesn't fit.

**Priya:** How does the message get sent?

**Tomás:** The agent emits an `agent.custom_tool_use` event. Your orchestrator checks its `evaluated_permission`, and if the call is allowed, makes the Slack request with the token it already holds. It then answers with `user.custom_tool_result`.

**Priya:** Does that mean exposing a server for Anthropic to call?

**Tomás:** It doesn't. The result goes back over the same authenticated event stream, so no public endpoint exists, and the sandbox never sees the token.